Ruby code that restores the `x-api-key` header for a gateway is installed differently depending on the Claude API client class, under API version `2026-10-21`. The standard client accepts the middleware once, at construction. The AWS client offers no such argument, so with `Anthropic::AWSClient` the same lambda travels with each call as `request_options: {middleware: send_x_api_key}`. The lambda's first line skips requests that don't carry the key, such as one redirected to another origin.

```ruby
send_x_api_key = lambda do |req, nxt|
  next nxt.call(req) unless req.headers["authorization"] == "Bearer #{api_key}"
  nxt.call(req.with(headers: {**req.headers.except("authorization"), "x-api-key" => api_key}))
end

client = Anthropic::Client.new(api_key: api_key, middleware: send_x_api_key)
```